A novelist uses the Claude desktop app to talk through plot ideas. Whenever a character books a restaurant or hails a ride, she worries that Claude will recommend an app, and she is considering unlinking all her services to keep chats free of such offers.

Unlinking isn't necessary. The **Connector search** toggle, found under **Settings > Capabilities** on claude.ai or in the Claude desktop app, is on by default. Switching it off stops Claude from searching the Connectors Directory, its catalog of MCP servers (connectors), for ones to suggest. In new chats, Claude also stops asking her to choose a connector before using one. Everything she has connected stays connected while the toggle is off. If she later wants recommendations again, turning **Connector search** back on brings suggestions back in new chats.